**A 400 error or an unanswered refusal from a fast-only fallback**

Two outcomes in Claude API server-side fallback trace back to one setting. In the first, the entire request fails with a 400 error because a fallback model has no fast mode. In the second, the earlier refusal comes back because your fast mode limit for the fallback model is 0 or used up. Both follow from an entry with `speed: "fast"`, which permits fast speed alone and never standard.